**Q: I've written plenty of test scripts, so I planned to list exact commands in my Outcomes rubric for Claude Managed Agents. Good idea?**

Describe the goal instead of the steps. In Outcomes (Managed Agents beta), the rubric is what the grader agent reads when it checks the writer agent's deliverable. A rubric that prescribes a specific command fails silently when that command isn't available, which means the check you cared about never runs. Define what counts as proof, such as a fetched page, a traced formula or a file:line reference, and leave the method open. The grader has the writer's full toolset and can find the proof itself.